The Output Handling guidelines of the cookbook-audit skill in anthropics/claude-cookbooks tell Anthropic Cookbook notebooks to remove extraneous output with `%%capture`. Three kinds are named: pip install logs, which are always suppressed; verbose debug statements; and lengthy stack traces, unless the notebook is demonstrating error handling. Relevant output stays visible, namely API responses that demonstrate functionality and examples of successful execution.

```python
%%capture
pip install <packages>
```